A developer of a travel itinerary builder is deciding what audience her identity provider should put in the JWT that authenticates her app. Habits from other services suggest either the token endpoint's full URL or her client ID, and she considers listing both to be safe.

All three options are wrong for Claude Platform OAuth, a beta service. The `aud` claim of the client assertion, meaning that provider-signed JWT, holds exactly one audience. Its value is the app's own **Expected audience**, found on the app's **Client authentication** tab. An example payload:

```json
{
  "iss": "https://idp.example.com",
  "sub": "workload:prod:claude-integration-backend",
  "aud": "https://auth.claude.com",
  "iat": 1791230000,
  "exp": 1791230300
}
```

Here the expected audience is `https://auth.claude.com`, but she should copy whatever her own app's tab shows.